Three teams at a payroll software vendor each own an agent, and a manager asks whether the tax team can be left off warnings that concern the onboarding team. The developer looks for a way to assign addresses per team.

The email settings of a self-hosted Claude Managed Agents server hold one list. Every address in `mail.recipients` gets every risk detection alert, whether it reports new high-risk sessions or a paused agent, and each recipient sees the others. All alerts come from the address in `mail.from`. Both settings are required, along with `mail.host`, and neither accepts display names.

```yaml
mail:
  host: smtp.example.com
  from: agent-alerts@example.com
  recipients:
    - tax-team@example.com
    - onboarding-team@example.com
    - benefits-team@example.com
```

With this file, the tax team reads all alerts. Taking its address off the list would stop all of them for that team.